**Q: Our Claude Code managed settings replace the Claude Desktop policy on our laptops, but they're just as strict. Will users get nagged anyway?**

They won't, provided those settings contain every limit. When Claude Code answers that it doesn't apply the policy values Claude Desktop sent, Claude Desktop (5.1231.0 or later, for sessions on the device) compares your organization's policy with the managed settings that Claude Code applies instead. If those settings hold every limit from your policy, you get no message, no warning, and no event. One exception involves a `policyHelper` that supplies the managed settings: versions before 19.56994.0 report a replaced policy whenever a helper supplies them, even if it returns every limit.